**`overloaded_error` on the Claude Code routine fire endpoint**

`overloaded_error` means that the service is temporarily overloaded and that the caller should retry after a short delay. On the experimental Claude Code routine fire endpoint (`POST /v1/claude_code/routines/{routine_id}/fire`), which starts a run of a saved routine on Claude Code on the web, this error type comes with HTTP status 503. Claude Platform pairs the same error type with a different status, 529. The status code therefore depends on which surface answered, while the name `overloaded_error` stays the same.